Claude Docs, the feature for writing documents with Claude, starts each draft from context that Claude already has. When you ask for a doc, Claude can draw on your files, memory, projects, skills, and the apps you have connected. A request such as "Write an onboarding guide for new hires from the benefits deck in my Google Drive" relies on this, and you don't begin from a blank page.